**Surely Anthropic can match the Claude traffic from our AWS account to our company. Why is there an extra step?**

It can't make that match alone. When a team calls Claude from an AWS account, Anthropic has no way to tell that the account belongs to your organization. That holds even if your security team is already approved for the Cyber Verification Program, one of the programs that give approved organizations more access.

A linked cloud account closes the gap. It is an AWS account, Google Cloud project, or Azure subscription that you've proved you administer, and once it is linked, your organization's programs can apply there. The link establishes whose account it is. Approval for each program is still something your organization needs separately.